**My understanding is that I no longer have to schedule scans in Claude Security. Have I got that right?**

Yes. With continuous monitoring, introduced in the October 21, 2026 release of Claude Security, Claude runs a deep baseline scan of the connected repositories and afterwards scans code changes regularly, based on their risk and complexity. The purpose is to keep the list of findings close to the current state of the code. Anthropic explained the design by noting that a single scan captures only one moment while code changes every day, and said teams had asked for coverage that stays current without anyone having to schedule it.